Reading a team's shared conversations, finding past decisions with source links attached, and sending updates to the team with context are the three jobs that one Claude marketplace plugin advertises. Its listing frames it as team messaging in which both people and AI agents take part. That plugin is Ando, and it can be added to Claude from its marketplace page at claude.com/marketplace/plugins/ando.